**Q: We approve a lot of things over email. Does an email approval count as evidence for SOX testing?**

It does, provided that the approver and the date are identifiable. The audit-support skill in Anthropic's finance plugin includes such emails among six kinds of sufficient evidence for a SOX control test. The other five are:

- screenshots showing system-enforced controls
- signed or initialed approval documents
- system audit logs showing who performed the action and when
- re-performed calculations with matching results
- observation notes that give the date, location and observer

Several of these carry a condition, as the email does. A re-performed calculation counts when the results match, and an audit log counts when it shows both the person and the time.